According to a script at a trucking company, Claude's fleet-tracking access reaches exactly one Slack channel. The script joins attachments to channels by channel ID and silently drops rows that have none.

The dropped rows matter. The access is a Claude Tag Bundle (a named set of access such as connectors and repositories), and the rows are its targets from the Claude Tag API, a beta for Claude Enterprise organizations only. This target has no channel ID:

```json
{
  "type": "slack_workspace",
  "id": "btgt_011CZkZuMc3dVk7xQpGw9StZ1CZkZxRe6gTk9uNyVs4adJ",
  "slack_workspace_id": "slws_011CZkZnWa7xPc3uJfZe5LgT",
  "created_at": "2026-09-12T08:17:02Z"
}
```

A `slack_workspace` target extends to that workspace's channels. The join therefore needs two rules: an `slch_` ID maps to one channel, and an `slws_` ID maps to a workspace plus its channels. Sharing a channel with another workspace also changes which Bundles apply there.